**Q: What triggers "bound to a different conversation" on the Claude API, and which models do it?**

The trigger is sending back a conversation history that you have edited while it still contains thinking blocks. The response is a 400 reading `Invalid signature in thinking block ... bound to a different conversation`.

The affected models fall into two groups:

- **On every account:** Claude Fable 5.2, Claude Mythos 5.2, Claude Opus 5.6 and Claude Sonnet 5.6.
- **Under preserved thinking:** Claude Fable 5.1, Claude Mythos 5.1, Claude Opus 5.5, Claude Sonnet 5.5 and Claude Haiku 5.5.

A 400 is not retryable, so replaying the same edited history fails the same way. The lasting fix is to stop editing history and keep the transcript append-only.